**Fable 5 safety testing results: link?**

They're in the system card, at https://www.anthropic.com/claude-fable-5-mythos-5-system-card. That Anthropic document records the safety evaluations and the deployment decisions for Claude Fable 5. Expect a second model name when you open it, because the same card also covers Claude Mythos 5.

The two models have the same specifications and pricing, but access differs. Claude Mythos 5 is offered separately for defensive cybersecurity workflows, and only organizations verified through Anthropic's verification programs, such as the Cyber Verification Program, can use it. Claude Fable 5 (`claude-fable-5` on the Claude API) is a legacy model that is still available.